Henrik owns his company's Claude organization. Whenever a colleague in a Slack channel mentions that Claude's setup needs a tweak, he leaves the conversation, opens admin settings and hunts for that channel.

Claude Tag offers him a shorter path for some of those changes. Any Claude reply carries a **Configure** link that opens the channel's Configure page on claude.ai. Owners see an **Admin** tab there, and so do Claude Tag admins, who are Enterprise plan members holding the **Claude Tag Admin** permission through a custom role. The tab's **Channel settings** card holds some of the channel scope's settings from admin settings.

The card covers only part of those settings, so Henrik still goes to `claude.ai/admin-settings/claude-tag` for anything it doesn't show.